**Q: I activated my work profile in the `ant` CLI and even exported `ANTHROPIC_PROFILE`, yet my Claude API requests seem to use some other credential. There's also a note on stderr. I thought the profile always wins?**

It doesn't. If `ANTHROPIC_API_KEY` or `ANTHROPIC_AUTH_TOKEN` is set in your environment, it takes precedence over the active profile and over a profile named by `ANTHROPIC_PROFILE`. API requests then go out with that key or token, and `ant` prints a note on stderr that says so, which is probably the message you're seeing.

To let the profile's credential apply, unset both variables in that shell:

```bash
unset ANTHROPIC_API_KEY
unset ANTHROPIC_AUTH_TOKEN
ant auth status
```

The `(active)` row under Credentials shows which source the CLI now selects.